One hour is an available lifetime for Claude API prompt cache entries, and code using the beta Rust SDK asks for it by changing the value given as cache control. A request that currently passes `CacheControl::ephemeral()` swaps it for an ephemeral control with an explicit TTL (time to live). The replacement expression is `CacheControlEphemeral::new().ttl(CacheControlEphemeralTtl::OneHour)`.

```rust
// Before: params.cache_control(CacheControl::ephemeral())
let one_hour = CacheControlEphemeral::new().ttl(CacheControlEphemeralTtl::OneHour);
let message = client.messages().create(params.cache_control(one_hour)).await?;
```